Overnight/Pre-Market Developments and Key Events Today are the two middle parts of the template in the morning-note skill (anthropics/financial-services). The first gives each company a one-line summary of its earnings or news plus "our take", and adds any relevant sector or macro development. The second is a list ordered by time entries: company earnings calls, economic data releases shown as expectations vs. our view, and conferences or investor days.